**Q: One of the tools I wrote generates a big report and takes ages. Do I have to wait for it to finish before I reply to Claude's tool call?**

Not necessarily. The Claude API offers async tools as an optional way to handle a slow user-defined tool, meaning a tool whose schema you write and whose code you run. With this approach, you answer the call with a `tool_result` block before the tool has finished, and you send the actual output later.

Adopting async tools means modifying the standard agentic loop. In that standard loop, while `stop_reason` is `"tool_use"`, your application runs each tool, formats the outputs as `tool_result` blocks, and sends them in the next request. For your report generator, the early `tool_result` and the later output become separate steps.